After capping an advisor model's output, you may want to know how often the cap is actually reached. The advisor tool on the Claude Messages API (beta) reports this per call: `"max_tokens"` means the advisor hit the limit, while `"end_turn"` is the typical value otherwise. These strings come from the same set the Messages API uses at the top level of a response. They appear in `stop_reason` on the plaintext or encrypted advisor result, a field omitted unless `max_tokens` is on the tool definition.